"Search and reference chats" is the setting in Claude Desktop that turns off search of earlier chats, a feature that v19.56994.1 (2026-12-22) added to third-party (3P) deployments. With the feature on, Claude reads an earlier chat when the user refers to it. In that release, admins could add `mcp__session_info__list_sessions` and `mcp__session_info__read_transcript` to `disabledBuiltinTools`, with the side effect that projects' main chats were turned off too.